**Q: I've done trademark research for years and I don't rely on an answer I can't trace. When Claude uses GleanMark, does it give me anything to check against?**

It does. According to the plugin's listing in the Claude marketplace, GleanMark results cite real USPTO serial numbers and registration numbers, which are the identifiers the United States Patent and Trademark Office uses for trademark applications and registrations. Results also link back to gleanmark.com. If you ask Claude who owns a mark or whether a name is already taken in a category, the GleanMark results carry these numbers and links, so you can identify the specific filings behind the answer and follow up on them yourself.